**Reaching documents and templates through a Claude plugin**

Listing documents, listing document sources, getting a document's signers and getting its download URL are the actions named by `signeasy_list_documents`, `signeasy_list_document_sources`, `signeasy_get_document_signers` and `signeasy_get_document_download_url`. Templates are covered by a separate pair, `signeasy_list_templates` for the list and `signeasy_get_template_details` for the details. Both groups appear in the Claude marketplace tool list of the contract-tracking plugin Signeasy.